**Quick one: which Claude apps can reviewers read transcripts from through the Compliance API, and who gets access?**

Access is limited to Claude Enterprise organizations. Their compliance reviewers can use the session endpoints to read transcripts, meaning the sequence of prompts, responses, and tool calls and results in a conversation, from these products:

- Cowork
- Claude Code
- Claude Science
- Claude for Microsoft 365
- The Claude add-ins for Google Docs, Google Sheets, and Google Slides
- Claude in Chrome
- Claude Tag
- The new projects experience

Coverage is not equally mature. It is stable for Cowork, Claude Code, and Claude for Microsoft 365, and in beta for the rest. Reading transcripts requires a Compliance Access Key with the `read:compliance_user_data` scope.